Picture a Claude Managed Agents session on a self-hosted sandbox that appears to wait for the client, yet no `agent.custom_tool_use` is pending and no `agent.tool_use` or `agent.mcp_tool_use` is asking for confirmation. The worker failed its claimed work item, typically through a memory-store mount error that only the worker host logs. The stream shows this as a `requires_action` idle with nothing to answer. Stop waiting, report the failure, repair the host, then re-queue the work with `user.interrupt`, shown here in TypeScript:

```ts
await client.beta.sessions.events.send(session.id, {
  events: [{ type: 'user.interrupt' }],
})
```